**`meetingState`**

`meetingState` is the in-memory JavaScript `Map` in which the partner-built Zoom plugin's meeting-events webhook example (anthropics/knowledge-work-plugins) holds the state of each meeting. Its keys are meeting IDs, and the event handlers read and write entries through `meetingState.set`, `meetingState.get` and `meetingState.delete`. A comment above its declaration warns that a database should be used in production.

```javascript
// Store meeting state (use database in production)
const meetingState = new Map();
```